An explicit yes is required before a non-lawyer can receive a "Clear to proceed" result on an employee termination from Anthropic's employment-legal plugin. The yes answers whether an attorney has reviewed the termination. If the user says no, Claude is told to hand over a brief to take to counsel, and it may still produce a marked DRAFT flagged for attorney review. This rule applies when the user's Role is set to Non-lawyer, and it comes from the consequential-action gate of the `termination-review` skill in the claude-for-legal repository.